Three jobs are running, and they finish minutes apart. Claude may end its turn before the first one is done, again after reporting on it, and again after the second. An application on the Claude Messages API handles each pause alike: hold until some running call has a result, deliver the late results in a `user` message, and process the reply, whether it calls tools or stops once more. Only when no call is left running does the application stop. That cycle is how an async tools conversation continues after `end_turn`.